The pull request process of the Anthropic SDK for Rust (anthropics/anthropic-sdk-rust) has six numbered steps in the contributing guide. A contributor forks the repository and creates a branch from `main`, then makes changes that follow the code style guidelines. Tests are added or updated as appropriate. Documentation is updated if the change affects public APIs or user-facing behavior. The contributor next runs the test suite and confirms that all tests pass. The last step is opening the pull request with a clear description of the change and its motivation.